`retries_exhausted` after an error at a thread's restart leaves scripts open only for a while in Claude Managed Agents (beta) sessions with async tools. The error is an `exhausted` one from outside a model request (a `session.error` whose `retry_status` type is `exhausted`), coming after you answer the last waiting call or after the server resumes a `running` thread. When the thread next runs, the server ends all of those scripts, even the ones that wait on you.